**I've been staring at the empty braces after the Claude Code feature in my devcontainer.json. I assume there are settings I'm supposed to fill in there, and I just haven't found them?**

There is nothing documented to fill in. The README of the `claude-code` Dev Container Feature, in anthropics/devcontainer-features, has an options table with columns for Options Id, Description, Type and Default Value, and that table lists no options. Each of the README's examples adds the feature with an empty object:

```json
"features": {
    "ghcr.io/anthropics/devcontainer-features/claude-code:1": {}
}
```

So the `{}` in your file matches the documented usage and can stay as it is.